Claude's Instrument Data to Allotrope skill is meant for standardizing the output of laboratory instruments such as cell counters, plate readers and spectrophotometers; these three are examples rather than a complete list. Once the data is in a consistent format, it is intended for downstream analysis, for regulatory submissions, or for integration with enterprise data systems.